**After a dropped connection I just run `for await` on the same Claude tool runner object again. That should resume it, right?**

No. In the TypeScript SDK, a consumed tool runner cannot be iterated a second time. Declare the variable with `let` and replace it with a fresh runner built from the old one's parameters:

```typescript
let runner = client.beta.messages.toolRunner({
  model: "claude-opus-5-6",
  max_tokens: 64000,
  tools: [getWeather], // your betaZodTool tool
  messages: [{ role: "user", content: "Weather in Paris and London?" }],
  stream: true,
});

// inside the catch block:
runner = client.beta.messages.toolRunner({ ...runner.params });
```

`runner.params` contains the conversation up to the point of failure. The failed turn was never appended to it, so the new runner re-issues that turn, and tool calls that had already completed are not run again.